**`budget_reached` as a session stop reason**

`budget_reached` is the `stop_reason` that a Claude Managed Agents (beta) session reports when its list cost, meaning consumption priced at public list rates, reaches the session budget. The session goes idle with this reason and is not terminated. Its history and its sandbox are preserved in the same way as those of any other idle session.